**Claude plans and message counts**

Claude's plans are Free, Pro, Max, Ultra, Team and Enterprise, and the plan a person is on affects how many messages they can send to Claude. No single message count applies to every account. The plan is also only one input: message length, attachment size, model choice and several other factors change how quickly the allowance is consumed. Organizations on a usage-based Enterprise plan are an exception, since they have no specific usage limits and are charged for consumption instead.